**Glossary of named objects in a Helm install of a Claude Enterprise MCP tunnel**

These names appear in the Helm troubleshooting commands for an MCP tunnel. For a research preview tunnel, the guidance applies only on release 3.0.0 or later.

**`mcp-tunnel` (install name).** Unless a step says otherwise, Helm commands assume this name and the file `values.yaml`. If your install has another name, substitute it in every step and command. Installs managed by Argo CD, `kubectl apply` or Kustomize borrow the Helm instructions wherever their own tool has none.

**`mcp-tunnel` Secret.** It can hold a certificate authority (CA) that is already on the tunnel. After a Helm install fails with a hook error, leave this Secret and its namespace in place, correct the error and run setup again. The instructions for running setup again say when `helm uninstall` is appropriate.

**`mcp-tunnel-setup` Job.** Its log explains a hook error:

```bash
kubectl -n mcp-tunnel logs job/mcp-tunnel-setup
```

Tunnel error messages fall into four lookup groups: errors in claude.ai, setup errors, tunnel client errors and proxy errors. This log belongs with the setup errors. The tunnel client's log and the output of its `doctor` command go with tunnel client errors, and the proxy's logs go with proxy errors after a failed `local proxy` check.

**`tunnel.connectTokenSecret`.** This Helm value has to name a Secret containing a key called `connect-token`. A new pod in `CreateContainerConfigError` is the cue to verify both the name and the key.

**`tunnel-tls`.** When a new pod sits at `Init:0/1`, see whether the server certificate's Secret, or one of its keys, is missing. If so, run setup again or create `tunnel-tls` again.